Running a single Claude Managed Agents session on `claude-opus-5-6` with no system prompt doesn't require editing the stored agent. Give the model ID as the new `model`, and pass Python's `None` for `system` so the prompt is removed for that session alone:

```python
client.beta.sessions.create(
    agent={"type": "agent_with_overrides", "id": agent.id,
           "model": "claude-opus-5-6", "system": None},
    environment_id=environment_id,
)
```

This Python SDK call in the beta namespace works as a per-session override because the `agent` object declares the type `agent_with_overrides`.